The Lovable plugin for Claude Code is not limited to its three main commands, `/lovable:build`, `/lovable:iterate` and `/lovable:db`. It also gives access to the full Lovable MCP toolset, meaning the tools of the official Lovable MCP (Model Context Protocol) server that the plugin bundles. That toolset includes project inspection, edit history, analytics, file uploads, and external integrations with Linear, Notion and Slack.